**Q: My agent is event-driven, so launch-your-agent will wire up webhooks at launch along with everything else, won't it?**

No, the launch-your-agent skill's primitive map defers webhooks. Three Claude Managed Agents primitives become NEXT-DIRECTIONS entries, the skill's plan for later versions:

- **Webhooks** serve event-driven runs or unattended monitoring, where the founder's backend subscribes.
- **Dreams** apply when memory will grow messy.
- **Self-hosted sandboxes** address compliance or residency needs.

"Deferred" has a specific meaning in the skill: the item lands in the Next-directions column of the overview page, `agent-overview.html`, and does not become an API call that day. The map lists no launch-time API call for any of the three.